# Code review: a shell script that archives MCP tunnel certificates

A pull request adds a bash script for a new integration. It archives a certificate of an MCP (Model Context Protocol) tunnel, which removes the certificate from the set that Anthropic trusts for the tunnel:

```bash
curl https://api.anthropic.com/v1/organizations/tunnels/$TUNNEL_ID/certificates/$CERTIFICATE_ID/archive \
    -X POST \
    -H 'Content-Length: 0' \
    -H 'anthropic-version: 2026-10-21' \
    -H 'anthropic-beta: mcp-tunnels-2026-05-19' \
    -H "Authorization: Bearer $ANTHROPIC_API_KEY"
```

**Request shape: correct.** For the Claude Admin API's beta Archive Tunnel Certificate endpoint, this is a well-formed call. It is a POST with no body, as `Content-Length: 0` states, and both IDs travel in the path.

**Endpoint choice: blocking.** This Admin API endpoint is deprecated and will be removed after a migration window. Because the script belongs to a new integration, it should target `/v1/tunnels` on the Claude API, send `anthropic-beta: mcp-tunnels-2026-06-22`, and authenticate with a WIF token carrying the `workspace:manage_tunnels` scope. The call as written suits only an existing integration during the window.

**Response handling: missing.** The script never inspects what comes back. The Admin API endpoint returns a `BetaOrganizationTunnelCertificate` object. Its example 200 response contains `id` (such as `tcrt_01JmWq4ZxnBvR7tKpY2sLdH9`), `tunnel_id` (such as `tnl_01Hx9Kp2RtQvMn3sWbYdLcF8`), `fingerprint`, `created_at`, `expires_at`, `archived_at`, and `type` with the value `"tunnel_certificate"`. Comparing `id` and `tunnel_id` with the inputs would confirm which certificate was archived.

**Error handling: missing.** Besides the general HTTP errors, the Admin API endpoint can answer with status 403 and the code `sandbox_egress_restricted`. The code is the value of `error.details.error_code` in the response body, so a script calling this endpoint should parse that field and report it.